**Activity Feed: two things the November 13, 2026 change left alone**

The Compliance API's Activity Feed narrowed its recording of account-level activities, such as sign-outs, on November 13, 2026, limiting them to members whose email domain the parent organization had verified. Two things stayed as they were. SSO sign-ins continued to be recorded as before, and activities that had been recorded ahead of the change remained in the feed.